Conditional Access, app assignment and similar Microsoft Entra controls have no effect on one kind of connection in Claude's Microsoft 365 connector. No administrator approves it, because the account holder gives consent alone. It runs through separate Microsoft applications and leaves the tenant's applications and consent out entirely. This describes personal Microsoft accounts, the only type those separate applications accept, which can be connected on Free, Pro, Max and Ultra plans.